Ingrid administers cloud resources for an engineering consultancy that uses Claude through Microsoft Foundry. She has been asked to remove a retired Skill, and the command she copied from a teammate points at `api.anthropic.com` with an `Authorization: Bearer` header, which does not match her Foundry resource and key.

On Microsoft Foundry, the Delete Skill request uses the resource's own hostname and passes the key in an `api-key` header:

```bash
curl https://$ANTHROPIC_FOUNDRY_RESOURCE.services.ai.azure.com/anthropic/v1/skills/$SKILL_ID \
    -X DELETE \
    -H 'anthropic-version: 2026-10-21' \
    -H "api-key: $ANTHROPIC_FOUNDRY_API_KEY"
```

Ingrid sets `ANTHROPIC_FOUNDRY_RESOURCE` to her resource, `ANTHROPIC_FOUNDRY_API_KEY` to her key and `SKILL_ID` to the Skill's identifier. The path begins with `/anthropic` before `/v1/skills/$SKILL_ID`, and the key is sent as the bare header value, without the word `Bearer`.